The `/init` command in Claude Code produces a first version of CLAUDE.md, the context file Claude reads at the start of every session. It is run in the repo:

```
/init
```

Claude then generates the file from what it finds in that repository. The result is a starting point, which the team next cuts down to what a new joiner would need on day one.